The session ID prints to the console, and the developer of a fitness-class booking app now has to tell the agent what to do: look over the waitlist logic.

Instructions reach a Claude Managed Agents session as events. In the TypeScript SDK, call `client.beta.sessions.events.send` with the session ID and an `events` array holding a `user.message`:

```typescript
await client.beta.sessions.events.send(session.id, {
  events: [
    {
      type: "user.message",
      content: [{ type: "text", text: "Review the waitlist logic" }],
    },
  ],
});
```

The `content` field is an array of blocks, and the instruction sits in a block of `type: "text"`. To follow the agent's response live, open the event stream with `client.beta.sessions.events.stream(session.id)` before this call, because the stream delivers only what happens after it opens. A job with one checkable deliverable starts with `user.define_outcome` instead, and a kickoff never sends both.